A Claude Managed Agent build can be left with finished sessions unarchived, literal dates in a deployment's `initial_events`, an API key that strayed outside `.env`, or no golden eval case. At close-out Claude looks at each: it archives the finished sessions, inspects `initial_events` for such dates, verifies where the key has lived, and stores a passed run as `evals/case-01/expected.md` when a golden case is lacking. These four actions form the hygiene sweep of the `wrap-up` skill in the GitHub repository anthropics/launch-your-agent.